A build engineer tidying the GitHub Actions workflows in the anthropics/claude-code repository notices that some jobs name an unusual machine. He would like every job to run on the same kind of machine and wonders whether he can switch these ones over.

For jobs that call Claude, he cannot. Those jobs carry this line:

```yaml
runs-on: ubuntu-24.04-firewall
```

`ubuntu-24.04-firewall` is a GitHub-hosted runner that filters the job's outbound network traffic. The repository's CLAUDE.md, which guides Claude Code and other coding agents working there, calls it the egress-firewall runner and lists it first among three protections for workflow jobs that call Claude. Its instruction is direct: "Do not move a job that calls Claude to another runner." The engineer therefore leaves the `runs-on` value of those jobs as it is during his cleanup.